**Retrieving token usage across a date range in the Claude API**

To see how token usage runs over time across a date range, a caller of the Claude API can send this request:

```
GET /v1/organizations/analytics/usage_report
```

Anthropic's documentation marks the operation as [Legacy], and its reference page sits among the beta organization analytics pages under the title Usage Report. The name given to the endpoint is "Get Token Usage Over Time".